**Decision guide: real tools or stubbed tools in a Claude app eval**

When you evaluate a Claude application that calls tools, you must choose whether the eval lets those tools run or replaces them with stubs, which are stand-ins that skip the real action.

**Start from real execution.** Whenever possible, send each case through the app's real entry point (the function, endpoint or script that turns user input into the output you care about) and measure the real outcome.

**Check for live external state.** Does the flow read a database, a search index or a customer's private documents? If it does, the eval will only be reproducible with fixtures (fixed test data) or a test instance of that system. Find out at the very beginning whether either exists, because the answer shapes all the later design choices.

**Stub only when a real run is unsafe or unrepeatable.** Two situations qualify:

| Situation | Example | Choice |
|---|---|---|
| The flow runs safely and reproducibly | Search against a test instance | Use real tools and grade the outcome |
| Real-world side effects make a run unsafe | Sending emails, writing to databases, deleting files | Stub those tools |
| The live state that the tools depend on has since changed | An index that no longer matches the recorded cases | Stub those tools |

**Change the grading target when you stub.** A stubbed email tool sends nothing, so there is no downstream effect to inspect. Grade the tool calls that the model made and the text of its response. The stub can optionally replay canned tool results, which are saved responses handed back to the model in place of live ones.